`agent.compaction` is the Claude for M365 OpenTelemetry span for one automatic conversation summarization, which happens when context nears the window limit. It is a child of the turn's root span, `agent.query`, with SpanKind `CLIENT`. The span carries `compaction.pre_tokens` (count before summarization), `compaction.post_tokens` (count after), `compaction.tokens_saved` (the delta), the Boolean `compaction.success`, and also `office.platform` and `office.version`. Its `compaction.trigger` attribute is `reactive` when the request was too long and `proactive` when the summary ran ahead of that.